**I found a saved floor layout in our plant profile with no version lines, and it's missing a couple of table columns too. How does claude-for-manufacturing read it?**

The floor layout contract in the claude-for-manufacturing plugin says that a layout lacking its `Layout version` or `Contract version` header line is read as version 1. Two defaults then apply to the machine rows. Rows with no `Read` column, which marks how legible the label on the drawing was, count as `clear`. Rows with no `Status` column count as `proposed`. The second default is the one you will notice, because only `confirmed` rows draw figures on the floor view in `daily-production-report`. Those machines show no figures until someone confirms them again.